Fatima, a platform engineer at a publishing house, has written one-off glue code to connect Claude to the company's article archive. A colleague suggests using an open standard instead, and she wants a guided lesson plan for it.

That standard is the Model Context Protocol (MCP), and Claude Academy's course "Claude with Google Cloud's Vertex AI" has a module named after it. The "Model Context Protocol" module begins with Introducing MCP, MCP clients and Project setup. Next come Defining tools with MCP, The server inspector and Implementing a client. Resources get two lessons, Defining resources and Accessing resources. Prompts also get two, Defining prompts and Prompts in the client.

Fatima can work through these in sequence to see tools, resources and prompts along with the client side. An MCP review lesson and a quiz on Model Context Protocol finish the module.